**I allowed `example.com` in my Claude Managed Agents environment, but the agent can't load `www.example.com`. Surely the parent domain covers subdomains?**

It doesn't. In a Claude Managed Agents (beta) cloud environment with `limited` networking, `allowed_hosts` is the list of hosts the sandbox may reach, and a bare hostname there matches that one host exactly. The entry `example.com` therefore leaves `www.example.com` blocked.

The wildcard has the opposite gap: `*.example.com` matches every subdomain of `example.com`, yet it doesn't match `example.com` itself. To reach the base domain and all its subdomains, list both forms. In Python, the `networking` entry of the environment's `config` looks like this:

```python
"networking": {
    "type": "limited",
    "allowed_hosts": ["example.com", "*.example.com"],
}
```

If `www` is the only subdomain you need, list `www.example.com` instead of the wildcard.